Qualifying for Zero Data Retention (ZDR) is the exception to a 30-day retention rule on one model. An organization that already has Legacy ZDR might be able to run the model under that arrangement, something it needs to check, and then it might not need anything further. An organization eligible for the Enterprise Frontier Safeguards (EFS) beta can apply EFS to the model. The model carrying this requirement is Claude Opus 5.6.